**Q: Our Claude API traffic comes in bursts with quiet stretches in between. The one-hour cache sounds like pure upside, right?**

It does fit bursty traffic, since entries stay alive through the quiet gaps, but the 2× write price has to be earned back with more reads. Take a model whose cache reads cost about 0.1× base input. With the 1-hour TTL (time-to-live), one write plus two reads comes to 2.2×, against 3× for three uncached requests, so at least three requests are needed. The default 5-minute TTL already pays off at two: 1.25× + 0.1× = 1.35×, versus 2× uncached.

Read prices vary by model. Where they are lower, such as 0.05× on Claude Opus 5.6 or 0.025× on Claude Fable 5.2, both break-even points shift proportionally.